**`<robot_credentials>` in computer use prompts**

`<robot_credentials>` is an example of an XML tag for passing login details to Claude when it works through the computer use tool, the Claude API feature for screenshot, mouse and keyboard control of a desktop. If the task requires signing in, place the username and password in the prompt inside such tags. Running computer use within applications that require login raises the risk of bad outcomes caused by prompt injection, so review Anthropic's guidance on mitigating jailbreaks and prompt injections before handing over credentials.